**Who pays when someone with no Claude account messages Claude in Slack**

The organization's bill covers a private Slack conversation with Claude when the sender has no connected Claude account and isn't a Slack guest. This option lasts for a limited time. To predict what Claude can reach there, picture a new channel created by that person in the same workspace: the access bundles (packages of connections, repositories, domains and plugins) it would receive are the ones in play, with no personal connectors added. Claude acts under its own identity. That is Claude Tag's one-to-one DM for unconnected members, on Team and Enterprise plans.